# Decision guide: Cowork project, claude.ai project, or both

Two things in the Claude apps are called a project, and they are stored separately. A Cowork project groups local folders, standing instructions, links, and a memory store for Cowork sessions in Claude Desktop. A claude.ai project is one that you made in Chat.

**Choose a Cowork project when Claude must work with folders on your computer.** It can hold local folders, and a claude.ai project can't. The Cowork project lives on your computer only, and you can't share it with teammates.

**Choose a claude.ai project when teammates need access.** It lives in your Claude account, and it can be shared on Team and Enterprise plans.

**Use both when local work depends on knowledge kept in Chat.** Link the claude.ai project into the Cowork project, and Cowork sessions can draw on its knowledge. The link doesn't merge the two projects, and the claude.ai project remains where it was.

**Think before you retire a Cowork project.** You archive it by opening the project's menu in the sidebar and choosing **Archive**. This takes the project off your list and deletes its metadata: the name, instructions, links, and memory. The exception is an organization that deploys Claude Desktop with its own model provider, where archiving keeps those items. The local folders that you attached aren't touched by archiving, and your files stay exactly where they are on disk.